# Choosing an authorization flag for the MCP Inspector CLI

The MCP Inspector CLI (`mcp-inspector --cli`) connects to a Model Context Protocol server, sends one request and exits. When the server requires OAuth, the right flag depends on who is present to sign in and where a token already exists.

**A person is at the terminal.** No flag is needed. The CLI runs the same loopback OAuth flow as the Inspector TUI, opening a browser and waiting for a callback on localhost.

**The run is a CI job.** Choose `--stored-auth-only`. A CI job can't complete the localhost callback, and this flag never starts interactive OAuth or step-up and never auto-opens a browser. It uses tokens from the shared store when they are present, and otherwise it fails immediately with `auth_required`.

**You already signed in through the web Inspector on this machine.** Choose `--use-stored-auth`, which reuses that token and refreshes it first if a refresh token is stored. The lookup is by URL, so `--server-url` is required.

```bash
mcp-inspector --cli --server-url https://api.example.com/mcp --transport http \
  --use-stored-auth --method tools/list
```

**The server needs more than a bearer token.** `--dpop` sender-constrains the server's tokens with DPoP (RFC 9449) for that run. For an ad-hoc `--server-url` it is the only way to enable DPoP, while a catalog entry's `oauth.dpop` setting applies without the flag. The CLI refuses `--dpop` together with `--use-stored-auth`, because that flag injects a plain bearer token. To present a stored token with proofs, pass `--stored-auth-only --dpop`.

**Neither stored-auth flag is given and nobody is there.** With no TTY on stdin or stderr, the CLI fails fast with `auth_required`. It does not hang for fifteen minutes on a callback that nobody will complete.